**Why a refusal can stand despite server-side fallback**

A refusal can remain in place on a Claude Messages API request that uses async tools even with server-side fallback set. When the request includes the wait tool, a running result (call in progress), or a late result (for an earlier call), the API passes over fallback models that lack async tool support. That may leave none for the category of the refusal, and then the refusal holds. This skipping is the behavior of `fallbacks: "default"`.